Which of twelve subsidiaries did the overnight poller actually reach? A developer at a construction holding company currently answers by lining up timestamps in the poller's log with the Claude Enterprise activity records, and the match breaks whenever two reads land close together.

The records already hold the answer. The poller calls the Compliance API's Security posture endpoint, `GET /v1/compliance/organizations/{organization_id}/security_posture`, which returns one organization's security controls per call. Each request that passes the key, scope and version checks without a query parameter records one `compliance_api_accessed` activity, and that activity's `url` names the organization that was read.

The field that looks more obvious, `organization_uuid`, does not work here. It is `null` when the request uses a key for the parent organization, which is what this poller holds. Grouping by `url` replaces the timestamp matching. Failed requests are recorded too, so an entry shows an attempt and not necessarily a completed read.